**Q: Are `Analytics.Projects.List` and `Analytics.Apps.Chat.Projects.List` in the Anthropic Go SDK just aliases for each other?**

No. They are two separate beta methods, and each has its own endpoint, params type and item type.

`client.Beta.Organization.Analytics.Apps.Chat.Projects.List` takes `anthropic.BetaOrganizationAnalyticsAppChatProjectListParams`, calls GET /v1/organizations/analytics/apps/chat/projects, and returns pages of `anthropic.BetaAnalyticsProjectActivity`.

`client.Beta.Organization.Analytics.Projects.List` takes `anthropic.BetaOrganizationAnalyticsProjectListParams`, calls GET /v1/organizations/analytics/projects, and returns pages of `anthropic.BetaAnalyticsSessionProjectActivity`.

The names can mislead: the longer method chain yields the shorter item type, `BetaAnalyticsProjectActivity`, while the shorter chain yields the type with `Session` in its name. Both wrap their items in `*pagination.PageCursor`.